**Worked example: one session in an on-demand self-hosted environment**

This example follows a Claude Code session at an organization that uses self-hosted environments, the feature Anthropic put into public beta on August 6, 2026 for running sessions on an organization's own infrastructure. The organization has chosen on-demand mode.

**Queueing.** A developer starts a session. The orchestrator, the on-demand component that watches for queued sessions, starts a runner as sessions arrive.

**Pickup.** The runner is a long-lived process deployed by the organization. It picks up the session and starts a Claude Code process for it.

**Building.** The organization pre-installed its compilers, SDKs and internal CLIs in the environment, so the session starts ready to build. Anthropic calls this benefit customizability.

**Reaching internal systems.** Because the session runs inside the organization's network, it can reach internal services, databases and registries, and none of them has to be exposed to the public internet.

**Data during the session.** The repository checkout, the build artifacts, the secrets and every file the session creates or modifies stay on infrastructure the organization provisioned. The developer's prompts, Claude's responses and the tool results travel to Anthropic for inference, and those tool results can contain code that Claude reads. The transcript is stored, which allows the developer to pick the session up from any surface.

**Finishing.** The orchestrator stops runners when work finishes, so the organization's capacity follows demand.